Feedback triage, a capability of the Craft.io integration for Claude, handles customer feedback kept in the Craft.io product management platform. The Claude marketplace listing for Craft.io says it submits, updates and analyzes that feedback. The listing gives three aims for doing so: to surface feature requests, to cluster themes, and to connect insights directly to work items.